Samir inherited a set of outbound-traffic policies when he joined a media company's infrastructure team. For each one he wants to know how broad it is and whether it attaches a secret to the requests it lets through.

Three fields on the Compliance API's `ccr_agent_proxy_rule_created` activity, available from `GET /v1/compliance/activities`, describe this for an agent proxy rule, which decides what happens to a session's matching outbound requests. `has_condition` shows whether a custom condition expression narrows matching beyond the host name patterns, ports, methods and paths. `injects_credential` shows whether the rule adds a managed credential to the requests it allows. `path_pattern_count` counts the path prefixes or regular expressions that narrow the rule.

A count of 0 means that the rule matches every path, not that it matches none. Samir can start with rules that combine 0 with `injects_credential` set to `true`.